Power users of a genealogy site keep a dozen family-tree tabs open. Each tab triggers its own login renewal on the server, and those users get kicked out more often than anyone else.

Signing in with Claude (a Beta Service on Claude Platform) expects one refresh at a time. Once a response has replaced a `refresh_token`, sending the old one again might also end the newest tokens. The server should let a single request refresh while the other tabs wait for its result.

Failures follow a different rule. After no response, a 429, or a 5xx, the server retries with the same `refresh_token`, waiting at least as long as any `retry-after` header says. If the earlier request had in fact completed, the retry returns `invalid_grant`, and the site needs to sign the person in again.